**Self-test: five questions on the Anthropic Java SDK**

**1. What must an application do before the SDK produces OpenTelemetry spans?**
It must register an OpenTelemetry tracer provider. The SDK then emits a span for every request it sends.

**2. A Claude API request needs an undocumented query parameter. Which method sets it?**
`putAdditionalQueryParam`. Its companions are `putAdditionalHeader` for headers and `putAdditionalBodyProperty` for body properties. The SDK's types follow the documented API, and these methods cover undocumented or not yet supported parts.

**3. A response carries a property that is undocumented. How is it read?**
Call `_additionalProperties()`.

**4. Do `.model("some-new-model")` and `.model(Model.of("some-new-model"))` differ on `MessageCreateParams.builder()`?**
No. Builder methods that take an enum-like type such as `Model` often include a `String` overload, which calls `of(...)` on your behalf. The word "often" matters: the overload is not promised for every such method.

**5. Write a call that enables context editing, a beta feature, on Claude Opus 5.6. What does it return?**

```java
import com.anthropic.models.beta.AnthropicBeta;
import com.anthropic.models.beta.messages.BetaMessage;
import com.anthropic.models.beta.messages.MessageCreateParams;
import com.anthropic.models.messages.Model;

BetaMessage message = client.beta().messages().create(
    MessageCreateParams.builder()
        .model(Model.CLAUDE_OPUS_5_6)
        .maxTokens(1024L)
        .addBeta(AnthropicBeta.CONTEXT_MANAGEMENT_2025_06_27)
        .addUserMessage("Hello, Claude")
        .build());
```

Here `client` is an `AnthropicClient` created with `AnthropicOkHttpClient.fromEnv()`. The result is a `BetaMessage`. Check the imports: `BetaMessage` and this `MessageCreateParams` live in `com.anthropic.models.beta.messages`, while `AnthropicBeta` is in `com.anthropic.models.beta`.